When a Claude API project lacks an eval to measure answer quality, timings can show a shorter wait but cannot show that the answers stayed as good. Changes made under those conditions keep the status of proposals, however favorable the numbers look. The `/claude-api latency-optimize` workflow of the claude-api skill marks this gap explicitly by putting the words "quality not checked" on such timings.